How does Claude know that a Markdown file of tasting-note rules is worth opening? A developer at a coffee subscription company asks this after writing two pages of house style that begin straight away with a heading.

To be an Agent Skill, the file is named `SKILL.md` and starts with YAML frontmatter, a block of metadata fields above the instructions. Two fields are required, `name` and `description`. At startup, only these two values from each Skill are loaded into the system prompt, and Claude reads the body once the Skill becomes relevant.

```yaml
name: tasting-notes
description: Writes tasting notes for coffee product pages. Use when the user asks for a roast or flavor description.
```

Each field has validation rules. `name` allows at most 64 characters (lowercase letters, numbers and hyphens only) with no XML tags or reserved words. `description` must be non-empty, at most 1,024 characters, and without XML tags.